A developer building a debate practice site wants students to see the exact words that Claude uses when it looks something up. Her stream handler prints only text, so the query never appears on screen.

In a streamed Claude Messages API response, a call to the web search tool opens with a `content_block_start` event whose block has the type `server_tool_use` and the name `web_search`. The query is not in that event. It follows in a `content_block_delta` event, as JSON text in the `partial_json` field of an `input_json_delta`:

```sse
event: content_block_start
data: {"type": "content_block_start", "index": 1, "content_block": {"type": "server_tool_use", "id": "srvtoolu_xyz789", "name": "web_search"}}

event: content_block_delta
data: {"type": "content_block_delta", "index": 1, "delta": {"type": "input_json_delta", "partial_json": "{\"query\":\"four-day school week studies\"}"}}
```

Her handler should detect the start event, read `partial_json` from the delta with the same `index`, parse the JSON and display `query`.